When input tokens on a Claude message thread hit the trigger of threshold compaction (beta `compact-2026-01-12`), the API summarizes and halts, storing neither its response nor the messages you just sent. Continuing from that response's `id` gives a 404 error. You recognize the moment by a `compaction` block, possibly among other blocks like those of server tools, and `stop_reason` `"compaction"`. Should the block have `null` as its `content`, no summary exists for seeding a new thread.